The Production Quality Review in the Zoom plugin's UI Integration Guide for Zoom Video SDK Windows assessed four samples against production standards: Win32, C++/CLI Wrapper, WinForms and WPF. It rated the quality of each as Good and marked each production ready as "Yes (with fixes)". The summary counted 4 minor issues for Win32, 4 for the C++/CLI Wrapper, 3 for WinForms and 4 for WPF.